An online marketplace classifies product listings with Claude Haiku and Claude Sonnet models. Its batch worker has throttling numbers that someone hard-coded in early 2026, along with a comment naming the organization's usage tier. The developer wonders whether those values still describe the account.

They may well be too cautious. On June 26, 2026, Anthropic raised rate limits across the Claude API. Claude Sonnet and Claude Haiku limits now match Claude Opus at every usage tier, and the tiers were consolidated into three: Start, Build and Scale. Most organizations moved to a higher tier, and none ended up with lower limits than before.

No action was required to receive the new limits, but a home-made throttle keeps enforcing its old values until someone edits it. The developer can look up the organization's tier and current limits in the Claude Console at https://platform.claude.com/settings/limits and update the worker to match.